**Do not stop iterating at the result (Claude Agent SDK)**

Leaving the message loop as soon as the result shows up can leave messages unread. In the Claude Agent SDK, the stream should be consumed until it ends on its own, as in this TypeScript loop:

```typescript
for await (const message of query({ prompt: "Summarize this project" })) {
  if (message.type === "result") {
    console.log(message.subtype);
  }
}
```

The reason is that `ResultMessage` ends the agent loop without always being the final message. A few system events can be yielded afterwards, and `prompt_suggestion` is one of them.